Where can preserved thinking be found in Managed Agents and not just in the Messages API? The feature, which decides whether reasoning from past turns is still usable, has a Messages API listing alone on both Amazon Bedrock offerings, both Microsoft Foundry hostings, and Claude Models on Google Cloud (Google managed). That leaves three platforms with a listing for each API: Claude Platform on AWS, the Claude API, and Claude Models on Google Cloud (Anthropic managed).